# Triage Notes: Three Requests Arriving at a City Library's Platform Team

The team builds on Claude Managed Agents (beta). Each request was sorted by asking whether a multiagent session fits, meaning one session in which a coordinator agent delegates to subagents.

**Request A: "Look into six e-book vendors, then summarize."**
Six vendors are six independent pieces, the first sign that favors multiagent over one long single-threaded loop. The requester worried about writing a scheduler. None is needed, because the coordinator receives delegation tools automatically and decides for itself when to call them. The application still opens a single session and reads a single stream.

**Request B: "Review the building renovation file along with the other agenda items."**
The renovation file alone would fill the agent's context with reading. That is the second sign, and it justifies a multiagent session as well.

**Request C: "Answer patrons' local history questions."**
This agent takes questions one at a time, so it produces each answer itself, without subagents that redo or grade that answer. Occasionally a question needs many archive files read. For that case the agent may pass the reading to copies of itself, using this `multiagent` value in the Python SDK's `client.beta.agents.create` call:

```python
multiagent={"type": "multiagent_20261001",
            "subagents": {"type": "enabled", "predefined_agents": [{"type": "self"}]},
            "workflows": {"type": "disabled"}}
```

Dynamic workflows, which run work with very many pieces, are disabled here, and the `system` prompt omits any sentence about starting a workflow run. The team would keep workflows on only if a question spanned hundreds of documents.